`ENABLE_BETA_TRACING_DETAILED` is a Claude Code environment variable that turns on detailed beta tracing. Set it to `1`, and also set `BETA_TRACING_ENDPOINT` to your OTLP/HTTP collector endpoint. The feature adds content-bearing span attributes and the `claude_code.hook` span. For interactive CLI sessions, your organization must additionally be allowlisted for the beta. Claude Code ignores both variables in project and local settings.

```bash
export ENABLE_BETA_TRACING_DETAILED=1
export BETA_TRACING_ENDPOINT="<your OTLP/HTTP collector endpoint>"
claude
```